Claude may think through several turns while a summary is being prepared in a separate request. Keeping that thinking valid requires the application to switch to the summarized history immediately: the first request after the block arrives should already carry it. With the Anthropic Python SDK, each turn therefore begins by testing the compaction `Future` with `if pending is not None and pending.done():`, makes the swap if it has finished, and only afterward appends the user's question and calls the API. This ordering is part of background compaction, a Claude Platform beta. On models with preserved thinking, the conditions for kept thinking must also hold.